Marcus leads a three-person mobile team that uses just a couple of Claude Code plugins. He would rather list those plugins in the settings file his team already edits than define them somewhere separate.

Claude Code 2.1.80, released on March 19, 2026, added a plugin marketplace source suited to that preference: `source: 'settings'`. With this marketplace source, plugin entries are declared inline in settings.json, so the list lives in the settings file itself. Marcus sets the marketplace's source to `'settings'` and writes his team's plugin entries there.

The same release simplified plugin install tips to use a single `/plugin install` command in place of the earlier two-step flow. Teammates can run `claude --version` to check that they have 2.1.80 or later before relying on the new source.